"You can handle this" or "loop in [X]" is the routing call that `/marketing-claims-review`, `/is-this-a-problem` and `/launch-review` make in Anthropic's product-legal plugin. The call rests on one setup answer: a name, a role such as the general counsel or head of product counsel, or "I decide myself." The user gives it when asked who handles a decision beyond their authority, an issue not seen before, a marketing claim needing scrutiny, or a launch risk above policy calibration. This is the escalation question of the `cold-start-interview` skill in anthropics/claude-for-legal.